**Rules for `"hosts": ["*"]` in the Claude Tag API**

`*` on its own is the host value that matches every host in a Claude Tag domain entry. Two conditions apply: the entry must be an allow entry, and `*` must be its only host.

```json
{"match": {"hosts": ["*"]}, "action": {"type": "allow"}}
```

A block entry can't use it. The Claude Tag API, a beta for Claude Enterprise organizations only, also refuses names with no dot, such as `localhost`, and wildcards over a top-level domain, such as `*.com`.